A revoked certificate authority (CA) stops serving a Claude Enterprise MCP tunnel with no grace period. Every install of the tunnel stack that still relies on that CA sees its requests fail right away. The failures end in one of two ways: an Owner (Owner or Primary Owner) adds the CA to the tunnel again, or you replace the CA. When the CA's private key could be exposed, never add it again, which leaves replacement as the remaining fix.